**Clean-configuration session in Claude Code: problem gone**

A clean-configuration session runs from an empty directory with `CLAUDE_CONFIG_DIR` set to a fresh directory such as `~/claude-clean/config` and with `--setting-sources user`. If the problem is gone there, the cause is in your user or project configuration. Copy `~/.claude.json` and the files in `~/.claude` into `~/claude-clean/config` one at a time. If none brings the problem back, go to your project directory in the same shell and start Claude Code without `--setting-sources user`. In Bash or Zsh:

```bash
CLAUDE_CONFIG_DIR=~/claude-clean/config claude
```

In PowerShell, the variable is still set, so run `claude`.